To avoid automatically shipping a compromised package, a team handling routine dependency updates can pin its versions and hold off on a new release for a reasonable time before adopting it. A scan for known risks in dependencies, done with a Software Composition Analysis (SCA) tool, belongs before each upgrade. Both practices are among the process changes that Anthropic Cybersecurity Lead Michael Moore lists for shortening patch timelines in his December 18, 2026 article "Seven security projects for defenders to start now."